`claude-opus-5-6` and `claude-sonnet-5-6` hold the latest tentative retirement date among Claude models: not sooner than December 21, 2027. Next come `claude-fable-5-2` and `claude-mythos-5-2`, at not sooner than November 9, 2027. All four are Active, meaning fully supported and recommended. Like every Active model, they have no deprecation date, only a tentative "not sooner than" retirement date. These dates apply to Anthropic-operated platforms such as the Claude API, while partner-operated platforms such as Amazon Bedrock set their own schedules.